A finance consultant advising a UK bookkeeping firm is asked whether staff can pull tax figures, overdue bills and journal entries into Claude. He wants to check the real list of tools before saying yes.

The marketplace listing for the Dext connector for Claude, which reads from the Dext bookkeeping automation platform and connected accounting software, includes these tax and ledger tools:

```
get_ct_estimate
get_vat_return
get_xero_bank_balances
invoice_lookup
list_invoices
list_aged_payables
list_aged_receivables
list_assets
list_journals
list_wages_journals
```

CT stands for Corporation Tax, and the connector offers estimates of it for an accounting period. He should pass on two conditions. Live bank balances are for clients connected to Xero. And according to the listing every tool is read-only, so the connector does not post journals or file returns.